A JSON body like the one below, delivered with HTTP status 200, tells a client that the Compliance API is enabled for its organization:

```json
{
  "state": {
    "type": "enabled"
  },
  "type": "compliance_settings"
}
```

The inner `type` gives the state, while the outer `type` names the kind of object. This is the success response of the Claude API's Get Compliance Settings endpoint, `GET /v1/organizations/compliance_settings`.